**Working code breaks on the first block of a response with thinking**

A Python line such as the first one below works when the answer leads the response and fails when Claude has thought first. Any Claude API response that includes thinking puts a `thinking` block at index 0, and that block has no `text` field. The repair is to filter by each block's `type` and read only the `text` blocks.

```python
# Fails when the response includes thinking
print(response.content[0].text)

# Works either way
for block in response.content:
    if block.type == "text":
        print(block.text)
```